**My sense is that these plans take a year or more to show up in the numbers. Does Anthropic's value-creation-plan skill agree?**

It does, for most cases. The `value-creation-plan` skill in the anthropics/financial-services repository advises being realistic about timing, and it states that most private equity value creation takes 12-24 months to show in financials. The skill still gives early results a role, noting that quick wins matter for momentum and credibility. That point comes with a warning: "don't over-rotate on cost cuts at the expense of growth". Quick wins, in the skill's 100-day plan, are things like pricing and obvious cost cuts pursued in the first 30 days after closing.